**What `claude plugin marketplace remove` deletes**

Running `claude plugin marketplace remove <name>` in Claude Code removes the named plugin marketplace, and it does more than that. It also uninstalls the plugins that came from the marketplace and, where it can, deletes their data, options and secrets.

```bash
claude plugin marketplace remove <name>
```

This is one way to deal with a marketplace whose name Claude Code refuses, if you don't want to keep it.